**Drawing a tree of helpers that called other helpers**

Sofia runs a migration agent whose helper agents sometimes start helpers of their own. She wants her debugging view to indent each message under the helper that launched its author.

The Python Agent SDK exposes this through `parent_agent_id` on `SessionMessage`, the type that `get_session_messages()` returns. A nested subagent is a subagent whose parent is another subagent. For messages from a nested subagent, `parent_agent_id` holds the agent id of that parent subagent.

The value is `None` in three cases: main-session messages, top-level subagent messages, and older sessions. It therefore identifies nesting only and can't separate the main agent from a first-level helper. The property requires Python Agent SDK 0.2.140 or later, so Sofia checks her installed `claude-agent-sdk` version first.

```python
def describe(msg):
    if msg.parent_agent_id is not None:
        return f"nested under subagent {msg.parent_agent_id}"
    return "main, top-level subagent, or older session"
```